**I'm writing a Python client for a Managed Agents multiagent session with dynamic workflows. Do I send the task first and then start listening?**

Do it the other way round: open the session's event stream, then send the task as a `user.message`. In Claude Managed Agents (beta), the Python loop that follows workflow runs starts like this, where `task` is the text of your request and `session` is the session you already created:

```python
with client.beta.sessions.events.stream(session.id) as stream:
    client.beta.sessions.events.send(
        session.id,
        events=[{"type": "user.message", "content": [{"type": "text", "text": task}]}],
    )
    for event in stream:
        print(event.type)
```

The send call sits inside the `with` block, so the stream is already open when the message goes out. The SDK sets the `managed-agents-2026-04-01` beta header on `client.beta.sessions.*` calls automatically.